Marta runs asset tracking for a logistics firm and wants a nightly export of the hardware registered in Zoom Phone. She plans to call two endpoints, List devices and List Smartphones, and wonders whether she has to request a separate permission for the smartphone list.

She does not. In the granular OAuth scopes reference bundled with the Zoom plugin in Anthropic's knowledge-work-plugins repository, both endpoints map to one scope. A granular scope is the permission string tied to an API endpoint, and here it comes in two variants:

```
phone:read:list_devices:admin
phone:read:list_devices:master
```

The table gives List Smartphones no scope name of its own. This listing scope is also distinct from `phone:read:device`, which the same reference assigns to Get device details.